**Our bank has run a few AI pilots and wants something real in production. Does Anthropic have any guidance for firms at that stage?**

Yes. Anthropic's financial services guide to building autonomous AI agents is written for financial institutions that are ready to move beyond AI experiments to production-scale deployments. It shows how to build secure, scalable AI agents using Claude, Anthropic's family of models, with deployment through Amazon Bedrock's fully managed generative AI infrastructure. The target is a deployment that meets the compliance, security and performance standards that a financial institution requires. A bank with pilots behind it and production ahead of it fits the intended readership, and it should expect the approach to pair Claude as the model with Amazon Bedrock as the infrastructure.